**Q: WSL and SSH Code sessions: do they come along with an export?**

No. With a Claude Desktop on third-party (3P) export and import, Code sessions on an SSH host or in Windows Subsystem for Linux (WSL) don't move. They stay on the old device, where you can still open them, and an SSH session's conversation is also saved on the host.

The zip file can hold copies of these conversations. If the import brings such a copy, it becomes a session on the new device that isn't connected to the host or to WSL. You may see these sessions' folders under **Folders with Code sessions on an SSH host or in WSL that weren't imported**.